An investor relations associate at an asset manager is preparing a client letter. She would like to type questions in ordinary English, but any number she quotes has to match what the portfolio team sees on its analytics platform.

According to Omega Point, its connector for Claude works this way. Users ask in plain language, and Claude returns deterministic answers that "tie out to the platform," meaning the figures agree with those on Omega Point itself. The connector runs the same risk and performance analytics that power Omega Point's institutional dashboards. She could ask, for example, how the portfolio's return splits by sector, a breakdown that the connector's performance and risk attribution covers. The tie-out is Omega Point's own claim about its connector, and using it requires an Omega Point account.